**Deletions without a written-out target on Windows**

A command like `cd out && rm -rf *` doesn't spell out what `rm` will delete. When Claude Code met an `rm` of this kind in Git Bash on Windows, asking or refusing was the behavior that release 2.1.358 replaced with a check of the command. The improvement is specific to Windows and belongs to Claude Code's auto mode.